**Q: I've been hunting through the Claude app on my iPhone for "Read and Send iMessages" and can't find it. It's an iPhone integration, right?**

No, and that explains the fruitless search. "Read and Send iMessages" and "Read and Write Apple Notes" are both extensions of Claude for Desktop on a Mac. Neither is an iPhone integration. With them installed, Claude reads your threads and writes your notes on the computer itself.

To get them, download Claude for Desktop on your Mac, open Settings, search for "Extensions", click that result, choose "Browse extensions" and install the two. Your iPhone still shows the outcome with nothing to configure on it, as long as Messages and Notes sync over iCloud.